Implementer agents in the Claude Code Migration Kit do the translating in Step 3. Like every other agent in that step, an implementer reads the rulebook, RULEBOOK.md. It then translates its one file. Anything the rulebook doesn't decide gets a greppable marker such as `TODO(port)`, and the implementer adds a status trailer at the bottom of the file. These duties are set by the kit's translation kickoff prompt, `prompts/04-translation-kickoff.md`.